A request that involves paying, such as ordering more shipping labels, brings up a suggestion in Claude Duet to link a wallet. The wallet it proposes is Shop Pay, from Shopify. A user therefore doesn't have to find the payment setting in advance, because asking for something that needs a payment surfaces the option. This happens in the Claude Duet research preview, which US users on Pro and Max plans can use.